In a newsroom, a fact-checking agent on Claude Fable 5.2 gains an archive tool when an editor approves access. The approval sometimes lands while the assistant's turn is paused, ending in a server-tool result. Text notes sent at that moment go through, but announcing the new tool returns a 400.

Position is the problem. On the Claude API, a tool change is a `tool_addition` or `tool_removal` block in an appended `role: "system"` message (beta `mid-conversation-tool-changes-2026-07-01`), the form that leaves earlier `thinking` blocks valid under preserved thinking. That message must follow a user message, for example the `tool_result` turn. Right after a paused assistant turn that ends in a server-tool result, a text-only system message is accepted and a tool change is rejected.

The agent should hold the approval, resume the paused turn first, and send the tool change after the next user message.